**Q: Our researchers have access through the Life Sciences Verification Program. I figured all of Anthropic's access programs work on the cloud providers, so they can move to Claude Desktop on a cloud provider with everyone else?**

Not with that access. Each Claude access program lists the platforms it supports, and those lists aren't the same for every program. The Life Sciences Verification Program is in beta and isn't yet available on third-party platforms. Access under it stays on Enterprise plans, Team plans, and the API.

When planning a move from Claude Enterprise to Claude Desktop on a cloud provider, check the supported platforms of every program your organization relies on, and account for users whose program access can't move yet.